To verify a migration, a parking-app developer diffs old and new exports of the same week and finds mismatches in three columns: workspace, geography and tier.

These are changed placeholders. The legacy Usage and Cost API wrote `workspace_id: null` for the default workspace, and the Usage and Cost Analytics API (beta) writes that workspace's real ID. For usage with no inference geo or service tier, the legacy values `inference_geo: "not_available"` and `service_tier: "standard"` both become `null`. The diff should map these values before comparing.

One saved filter survives: `inference_geos[]=not_available` still matches rows without an inference geo, although those rows now show `null`.

The workspace change doesn't apply to a Claude Enterprise integration that uses an Analytics API key. Such an integration receives `null` for both `workspace_id` and `api_key_id`.